**Import in Claude Desktop on 3P**

Import is the feature of Claude Desktop on third-party (3P) that copies earlier Claude history into the app. It brings in a user's claude.ai conversations and projects, along with any tasks and Code sessions that an earlier install left on the same machine. All of it is written to the local session store. From there, the user can pick up work begun on claude.ai and continue it with the organization's own inference provider. The import wizard is off by default until an administrator turns it on.